**Which part of S3 onboarding for EFS still needs a person in the Console?**

*Writing a runbook. I want to mark each step "automated" or "manual".*

Mark the setup file as a Claude Console step. For Enterprise Frontier Safeguards (EFS, beta) customer-owned storage on Amazon S3, the Admin API handles most steps but not that one: an Organization Admin gets the setup file from the Claude Console. Three operations can go in the automated column, since the Admin API can register the bucket, check it, and attach it to a workspace. That makes the API a good fit when you want a scripted setup or have many workspaces to manage. Name the Organization Admin in your runbook so that the Console step has an owner.